**A teammate says structured outputs work everywhere Claude does, Managed Agents included. True?**

Your teammate is wrong about Managed Agents: structured outputs, which make Claude's response follow your schema, are not available there. You use them through the Messages API (`/v1/messages`), where every model supports them. That holds on each of these platforms:

- Claude API
- Amazon Bedrock
- Amazon Bedrock (bedrock-runtime)
- Claude Platform on AWS
- Claude Models on Google Cloud (Anthropic managed)
- Claude Models on Google Cloud (Google managed)
- Microsoft Foundry

If your code needs schema-conforming JSON from Claude, send the request to the Messages API on one of those seven platforms.